Priya runs several copies of a background service for a telehealth scheduling company, and each copy starts the same catch-up job that compares stored meeting records with Zoom. She wants only one copy to do that work.

The Zoom plugin's reference "Distributed Meeting Creation and Event Processing with Fallbacks" (`partner-built/zoom-plugin` in the GitHub repository anthropics/knowledge-work-plugins) solves this with leader election through a distributed lock. Its example reconciliation scheduler, `reconcileLaggingMeetings`, wraps its work in `withLock` under the key `'zoom:reconcile:leader'`:

```ts
await withLock(deps.lock, 'zoom:reconcile:leader', async () => {
  const lagging = await deps.stateStore.listLagging(5 * 60_000, 250);
  for (const item of lagging) {
    await deps.reconcile(item.meetingId, item.hostUserId);
  }
});
```

The `withLock` helper calls `lock.acquire(key, 10_000)` and returns immediately when it does not get the lock. Only the instance that acquires the lock runs reconciliation, and the helper releases the lock in a `finally` block.